**Version history: the `crossSessionInbound` warning in Claude Code**

The Claude Code setting `crossSessionInbound` has three valid values: `"accept"`, `"hold"`, and `"refuse"`. Before v2.1.248, Claude Code ignored an unrecognized value, such as the typo `"reject"`, without warning. In v2.1.248 and later it shows a warning, which for that typo begins:

```text
"crossSessionInbound" must be one of "accept", "hold", "refuse"; received "reject".
```